Three bugs hide in an astronomy-club observing planner on Claude Fable 5.2, and each makes a later request differ from what was sent earlier. That breaks preserved thinking, the Claude API check that replayed `thinking` blocks still match the conversation before them. The `prefix_diff.py` script locates each edit by path in an attribution line:

```text
system[0] changed at char 53: "... Be concise." -> "... Be concise. Current time: 2026-09-02T15:04:05Z."
messages[2] (user) content[1] (text) removed: {"text":"<reminder>Answer in one sentenc...
messages[1..2] removed (assistant, user)
```

The first line shows a system prompt that gained a current-time stamp at character 53, so the developer checks the prompt builder. The second shows a reminder text block stripped from a user message, which points to the cleanup code. The third shows an assistant turn and a user turn dropped, which leads to history trimming.